**When a saved brand rule changes**

Terminology and policies change, and a rule that a marketing team saved for Claude in Slack may stop being right. The team isn't stuck with it. Someone can ask `@Claude what do you remember about this channel?` to view the saved entries, then instruct Claude to update the one that needs changing. These entries make up Claude Tag's channel memory, which "remember for this channel" messages fill and which stays open to both checking and correction.